A short prompt that cached on one Claude model can stop caching after a move to another, even though its text is unchanged. The reverse happens as well, with a previously uncached prompt beginning to cache. Both effects come from the minimum cacheable prefix, a length threshold for prompt caching on the Claude API that differs between models, so every model switch calls for testing short prompts again.